To find out which built-in plugins an organization's settings have locked on or off, a Claude Code user opens `/plugin` and looks at its Built-in tab, where the plugins are grouped and given plain names. Someone who prefers an empty prompt without the "Try …" examples uses the switch labelled "Example prompts", also in `/plugin`. Both came with version 2.1.333.